Context editing was the costliest lever on Anthropic's 20-issue triage run with Claude Sonnet 5, measured on August 19, 2026. Against a baseline of $0.42 USD a run, which had prompt caching and input trimming (image resizing and tool search) only, it cost 73% more. The other two context lifecycle levers made no countable difference. Compaction ran once near the end of each run and cost 7% less, under the 10% threshold that Anthropic treats as no change. The prune rewrote nothing, since no search result was longer than its 2,000-character threshold.